Sending a message to a new agent in the browser console of a self-hosted Claude Managed Agents server happens in the box at the bottom of a session's page. That page opens after you click **Start session** on the agent's page, pick an environment, and confirm with **Create session**. The agent comes first: under **Agents** in the sidebar, click **Create agent**, choose a starting point like **Blank agent**, supply a name, and finish with **Create agent**.